**Headers accepted by Set Spend Limit**

Set Spend Limit, the Claude API's beta method at `POST /v1/organizations/spend_limits`, lists two request headers, and both are optional. `anthropic-version` is a string. `anthropic-beta` is an array of AnthropicBeta values. A curl call for this method can pass the version string in the usual `-H` form, alongside the content type and authorization headers.

```bash
-H 'Content-Type: application/json' \
-H 'anthropic-version: 2026-10-21' \
-H "Authorization: Bearer $ANTHROPIC_API_KEY"
```